Claude Cowork, Anthropic's product for handing tasks to Claude, shares one home with chat on web and desktop as of the July 7, 2026 update. A user's projects and artifacts also live together across both chat and Cowork. Anthropic summarized the effect of the two changes by saying, "Delegating is now as easy as asking."